**Isn't OpenTelemetry in the Anthropic SDK opt-in? I expected an enable flag, and I have one client that should produce no spans.**

It works the other way around. Spans are on by default, and you turn them off for an individual client. One case for doing so is when another library already traces the SDK. In Python:

```python
quiet_client = Anthropic(open_telemetry=False)
```

Go uses `option.WithoutOpenTelemetry()`, and Rust uses `.open_telemetry(false)`. In TypeScript, Java and PHP the option is named `openTelemetry`, and in C# it is `OpenTelemetry`.

The environment variable form is `ANTHROPIC_OPEN_TELEMETRY=false`. An `open_telemetry` option passed to a client in code overrides the environment variables.